**How does material-contract-schedule record why a contract made the list or didn't?**

That happens in Step 2 of the workflow in the material-contract-schedule skill, part of Anthropic's corporate-legal plugin. Every contract reviewed in diligence gets a row in a table with three columns: the contract, the prongs (criteria) of the purchase agreement's Material Contract definition that it meets, and whether it is included on the schedule. The skill's template looks like this, with CoC standing for change of control:

```markdown
| Contract | Meets prong(s) | Include |
|---|---|---|
| [name] | [$X+ annual value; CoC provision] | Yes |
| [name] | [none] | No |
```

Contracts that meet no prong still appear in this table, marked "No".